**My project's `.mcp.json` defines a server, and my app passes one with the same name to `setMcpServers()`. Whose tools does Claude get?**

Yours. With the TypeScript Agent SDK, when a stdio, HTTP or SSE server that you pass to `setMcpServers()` shares a name with one from an MCP installation scope such as `.mcp.json`, the session uses your server's tools under that name. The installation-scope server's tools aren't used for it.

Older versions had a catch. Before Claude Code v2.1.305, Claude Code could disconnect your server and connect the installation-scope server when your app reloaded plugins. If you see the tools switch after a plugin reload, check whether you're running a Claude Code version earlier than v2.1.305.